A children's science magazine runs a Claude chatbot that speaks as its pirate mascot. The web developer wants better scores on a test set of factual questions and has no preference about how they are reached. Dropping the pirate voice might well tighten the answers, and the editors would be furious.

In the `/claude-api hillclimb` workflow, which changes an app round by round against an eval, "whatever moves the target" is an acceptable scope. It still comes with a follow-up question about what is off-limits, because there is almost always something. Typical entries are a compliance disclaimer, a tone requirement and a contractually required tool.

The developer puts the mascot's voice on that list before the first round. From then on it is a hard constraint, and the loop leaves it alone even when an edit there looks likely to raise the score.